**Our admin is still reviewing the zero data retention agreement. Can engineering start wiring in Claude user profile IDs meanwhile?**

Yes. Creating user profiles and sending their IDs on requests both work without accepting the terms for offering zero data retention (ZDR) to end customers, so that work can go ahead in parallel.

The terms gate something else: offering ZDR in promptable offerings, where the people using your product can direct or prompt the model. For that, you must accept the terms and check which end customers are eligible. Having the profiles in place doesn't make anyone eligible, since not all end customers qualify. Sending user profile IDs on requests is also a prerequisite for offering ZDR, so the early integration will be needed later.